**Dozens of dashboards fixed in under an hour**

In less than an hour, dozens of Anthropic dashboards affected by one caching error were functioning at full capacity again, according to the company's data team. The investigation began with a single slow revenue dashboard, which had uncached query results plus a bug delaying how results reached the page. Its owner chose to fix the cache immediately and handle the bug separately. A data team member reviewed the caching fix, which was written by Claude in a Claude Tag thread that the team recounted on August 13, 2026.